**Q: New to the Claude TypeScript SDK. I have `report.pdf` on disk. How do I get it uploaded, and what do I keep from the response?**

Use the Files API through `client.files.upload`, wrapping a read stream with the SDK's `toFile` helper and stating the file type. This needs `@anthropic-ai/sdk` 0.119.0 or later and no beta header.

```typescript
import Anthropic, { toFile } from "@anthropic-ai/sdk";
import fs from "fs";

const client = new Anthropic();

const uploaded = await client.files.upload({
  file: await toFile(fs.createReadStream("report.pdf"), undefined, {
    type: "application/pdf",
  }),
});

console.log(uploaded.id, uploaded.size_bytes);
```

Keep `uploaded.id`, the file ID that you pass as `file_id` in Messages API content blocks. The `size_bytes` field gives the file's size in bytes.